**Allow Auto mode and Disable bypass permissions mode**

**Allow Auto mode** and **Disable bypass permissions mode** are settings on the **Capabilities** page that affect site approvals for Claude in Chrome, Anthropic's browser extension, in Claude Desktop on third-party (3P). Turning the first off and the second on keeps the approval question for every site. The admin makes the same changes in any permission policy that sets them. This has a cost: the safety classifier then no longer reviews Claude's actions on a site.